**Q: We depend on Anthropic's Excel Skill through the Claude API and want our deployed behavior to stay put. Do I look up a `skver_...` ID to pin it?**

The `skver_...` format belongs to custom Skills. Anthropic's pre-built Agent Skills use date-format versions such as `20251013`, and Anthropic releases new versions as it makes updates. For stability, set the `version` field of the Skill's `container["skills"]` entry to an exact date-format version.

If you send `"latest"` or leave `version` out, requests use the newest version of the Skill, which suits development but lets behavior change when an update arrives. A version is always a string, so write it in quotes in JSON or YAML even though `20251013` looks like a number.